`domain_already_exists` is an error code of the beta Claude Tag API with HTTP status 409. It means another Bundle Domain of the Bundle has the same `match` and `action`. The details object, `BetaDomainAlreadyExistsErrorDetails`, gives that Bundle Domain's identifier in `domain_id`, a string starting with `apr_`.

```
BetaDomainAlreadyExistsErrorDetails
  domain_id: string
  error_code: "domain_already_exists"
```